**Design note: inline PDFs or the Files API on Claude Platform**

A service that sends PDFs to Claude through the Messages API can deliver a file in the request itself, as base64 data in a `document` block, or upload it with the Files API and refer to it by `file_id`. The Files API suits PDFs that are used repeatedly and avoids encoding overhead. Three other considerations bear on the choice.

*Platform reach.* The Claude API, Claude Platform on AWS, and Claude Models on Google Cloud (Anthropic managed) list no source restriction, for any model, in either the Messages API or Managed Agents. Amazon Bedrock covers those two interfaces as well but takes only base64. Microsoft Foundry supports PDFs in the Messages API and ties `file_id` sources to a Hosted on Anthropic deployment. A code path built on `file_id` therefore needs a base64 alternative if Bedrock is a target.

*HIPAA.* Eligibility follows the delivery route. It extends to PDFs sent inline through the Messages API and excludes those that go through the Files API.

*Zero data retention.* PDF support is eligible, and `/v1/messages` is the endpoint to which this applies. Covered Models are subject to restrictions, so the model selected matters to this consideration.

| Consideration | Inline base64 | Files API (`file_id`) |
| --- | --- | --- |
| Amazon Bedrock | Supported | Not supported |
| Microsoft Foundry | No condition listed | Needs Hosted on Anthropic deployment |
| HIPAA | Eligible through the Messages API | Not eligible |